**Unactivated buckets, wrong IDs and mismatched profiles**

Skipping activation, or passing an `external_storage_id` that matches no External Storage record in your organization, makes an Admin API attach of a Google Cloud Storage bucket fail. Either mistake returns `storage_not_attachable`, and the remedy is activation or a corrected ID followed by another request. A separate rule in the Enterprise Frontier Safeguards beta requires the workspace and the bucket to share a user profile unless neither has one. Breaking that rule puts `storage_profile_mismatch` in `error.details.error_code`, with a `message` that says what to do.